A food truck owner's nephew wrote a one-line shell command that asks Claude for a slogan of the day to send to the truck's LED sign. The sign currently scrolls the entire JSON response, braces included.

Only the first piece of text is wanted. The Claude Messages API returns `content` as an array of blocks, each with a `type`, so the script captures the response in a variable and has `jq` pick the first block whose type is `text`:

```bash
response=$(curl -s https://api.anthropic.com/v1/messages \
  -H "Content-Type: application/json" \
  -H "x-api-key: $ANTHROPIC_API_KEY" \
  -H "anthropic-version: 2026-10-21" \
  -d '{"model":"claude-opus-5-6","max_tokens":16000,"messages":[{"role":"user","content":"One slogan for a taco truck."}]}')

echo "$response" | jq -r 'first(.content[] | select(.type == "text")).text'
```

The `-r` flag strips the JSON quotes, so the slogan reaches the sign without quotation marks wrapped around it.